Content scanning for Skills is something a Claude Enterprise organization can switch on, and its coverage depends on the upload route of a custom Agent Skill.

| Upload route | Scanned when the feature is on |
|---|---|
| claude.ai | Yes |
| Claude Cowork | Yes |
| Skills API | No |
| Claude Console | No |

The feature's full name is Skill content scanning. The Skills API refers to the Claude API's `/v1/skills` endpoints.